Two things are absent from the contract that an email provider sent to Rafael, a commercial lawyer. It sets no deadline for reporting a security incident, and it never says the data will be erased.

Rafael's company is the controller here, since it is reviewing a vendor's Data Processing Agreement. The dpa-review skill in the privacy-legal plugin of Anthropic's claude-for-legal repository lists both gaps in its controller-side review. With no breach notification timeline, the vendor tells the controller whenever it likes. The skill has Claude research the applicable regulatory floor, the legal minimum, and require the team's playbook position. With no deletion commitment, the data lives forever. The skill has Claude require the playbook position on deletion plus certification on request. The playbook positions come from the plugin's config CLAUDE.md.